**My script sends every lookup to Get Chat Project Usage, and it worked until some teams adopted the new projects experience. What am I missing?**

A second endpoint. The Claude Enterprise Analytics API splits name lookups by the start of the project ID. Get Chat Project Usage is for IDs that begin with `claude_proj_`. IDs that begin with `chan_` come from the new projects experience, and their names come from Get Project Usage. Have the script read the prefix of each `claude_project_id` in your Usage and Cost Analytics API report and use the matching endpoint, with the same Analytics API key for both. Reporting by project is in beta for Claude Enterprise organizations with access to project tags.